**Binary endpoints in the clinical-trial-protocol skill's sample size text**

Anthropic's clinical-trial-protocol skill sets out the contents of protocol Section 9.2, Sample Size Determination, for a binary primary endpoint, such as the proportion of participants achieving treatment success at 6 months. The draft gives the expected proportion in the control group (P1) and in the treatment group (P2), each based on similar trials, and the absolute difference P2 − P1. It names a chi-square test or Fisher's exact test and states two-sided alpha (typically 0.05), power (typically 80%), the allocation ratio, and the sample size per arm and in total.